**I'm a history major, so it's all essays and dense readings. I figured AI could only write the essay or summarize the chapter for me. Is there a way to use Claude that actually teaches me something?**

There is. Claude Academy's AI Fluency for Students course gives example study protocols, meaning specific instructions to an AI learning partner for a particular learning need, and two fit your work. For writing, it suggests "Help me develop my own arguments through questioning". For reading comprehension, it suggests "Ask me to explain key concepts in my own words". With the first, the AI asks questions and the arguments remain yours. With the second, you do the explaining. Both can be used with Claude or another AI assistant.